Utility bills are hard for traditional optical character recognition (OCR) when meter numbers and past usage appear in charts, and many reach Freedom Forever as photos of a handheld document. The solar installer checks about 1,500 such documents against its internal system requirements with an agent. "We even found cases where our validation rules had gaps," said Rob Richardson, VP of Product. With web search turned on, he said, the agent supplied missing information for deeper validation and saved what it learned to a knowledge base so later runs are more capable. This deployment is Freedom Forever's Claude file validation agent.